Opus 5.5 at its default `medium` effort is the baseline in the Claude Cookbook notebook "Latency Optimization on the Claude API", published November 2, 2026. The notebook starts there because Opus 5.5 gets most of the notebook's tasks right, and there is no point speeding up a configuration that can't do the work in the first place. Sonnet 5.5 and Haiku 5.5 are the other models it compares, defined in Python as follows:

```python
OPUS, SONNET, HAIKU = "claude-opus-5-5", "claude-sonnet-5-5", "claude-haiku-5-5"
MODELS = (OPUS, SONNET, HAIKU)
```